Three kinds of condition in the Anthropic C# SDK (anthropics/anthropic-sdk-csharp) are kept out of the `AnthropicException` hierarchy on purpose. A cancelled call or a client-side timeout reaches the caller as `OperationCanceledException` or `TaskCanceledException`. Asking a platform client for an operation it can't offer produces `NotSupportedException`. Passing a bad argument to a public entry point results in `ArgumentNullException` or `ArgumentException`.

```csharp
try { await client.Messages.Create(parameters); }
catch (AnthropicException e) { Console.WriteLine(e); }
catch (OperationCanceledException e) { Console.WriteLine(e); }
```